**A blank line where the Deployment name should be**

You look up your self-hosted Claude Managed Agents server on Kubernetes and `echo "$server"` prints nothing. Before anything else, confirm which cluster `kubectl` is talking to. The variable is filled by a query that asks for Deployments by label and extracts their names with a JSONPath expression:

```bash
server=$(kubectl -n cma-server get deployment -l anthropic.com/role=server -o jsonpath='{.items[*].metadata.name}')
```

The query looks in the namespace `cma-server`, and the label that it matches is `anthropic.com/role=server`.